**Q:** Do I have to write a paging loop for the cost report, or is that handled?

**A:** It depends on the client. The Usage and Cost Analytics API cost report is paginated, including the beta Claude Enterprise reports grouped by claude.ai project and project tag. The SDK and the `ant` CLI request every page for you, so a Python `for` loop over the result of `client.beta.organization.analytics.cost.list` reaches all rows. With cURL, you request each page yourself: check `has_more` in the response, send the same request again with `page` set to the response's `next_page` value, and repeat until `has_more` is `false`. Stopping earlier leaves rows out of your totals.